The BiggerPockets plugin for Claude, which brings real estate investment analysis into Claude, provides nine tools. In alphabetical order they are `brrrr_calculator`, `flip_calculator`, `health_check`, `mortgage_calculator`, `rehab_estimator_calculator`, `rental_calculator`, `search`, `seventy_percent_rule_calculator`, and `wholesale_calculator`. The plugin's deal calculators require BiggerPockets Pro or an active free Pro trial, while its content search is available to all BiggerPockets members.